**Q: To "fix" a conversation, we rewrite an old message in the stored history and resend it. That now gives a 400 on Claude Fable 5.2. What's going on?**

You're likely failing the prefix check. On Claude Fable 5.2, a request that fails this check gets a 400 error, and resuming a stored conversation can fail it if you changed `system`, `tools`, or an earlier message.

Leave the existing history as it is and add the correction at the end. There are two ways to change instructions partway through a conversation. You can put the new instructions in the newest turn. Alternatively, where mid-conversation system messages are available, you can append a system message to the conversation.